Planning next year's rollout, an architect at a university ed-tech group counts seven AWS accounts for the main organization and five for a sister organization, and assumes each gets its own allowance. The two organizations are linked together in Anthropic's Verification Portal, so they draw on one pool. By default you can have 10 linked cloud accounts on each cloud, and organizations linked together in the portal share that number. Twelve AWS accounts exceeds it, and past the limit the portal shows "Account limit reached". The count is per cloud, so Google Cloud projects or Azure subscriptions don't use up the AWS ten. A second limit affects any account both organizations use: an account can be linked to one organization at a time, and only Anthropic can move it to another.